**Q: What was next on CircleCI's roadmap with Claude?**

As described in Anthropic's CircleCI case study, the company's roadmap builds on Claude's advancing reasoning capabilities and names three areas. The first is automated test management, the second is build optimization, and the third is predictive maintenance that anticipates issues before they affect workflows. These appear as roadmap items, and the case study attaches no release dates to them. CircleCI had already built Chunk with Claude, an autonomous agent that identifies and resolves CI/CD-related maintenance issues with minimal human intervention.